A customer of a travel-itinerary builder submits a trip with the wrong dates, and the agent is already busy on it. The Ruby team's only remedy is restarting the whole process that handles jobs.

Claude Managed Agents (beta, header `managed-agents-2026-04-01`) has a targeted call for self-hosted environments. `POST /v1/environments/{environment_id}/work/{work_id}/stop` asks the worker handling one specific session to shut that session down; `work_id` identifies the session's work item. The SDK and CLI forms are:

- Ruby, Python and TypeScript: `client.beta.environments.work.stop()`
- Go and C#: `client.Beta.Environments.Work.Stop()`
- Java and Rust: `client.beta().environments().work().stop()`
- PHP: `$client->beta->environments->work->stop()`
- CLI: `ant beta:environments:work stop`

The team's operations tooling should make the call from outside the worker host with the organization API key. By default the item goes to `stopping` and becomes `stopped` after the worker confirms.